**Q: This morning Claude Code told me it "couldn't read your organization's settings or policy" and started without Code Mode. It worked yesterday. What should I try?**

Begin by starting Claude Code again. If your Enterprise Admin Console sign-in has ended, sign back in and select your organization:

```bash
claude auth login
```

Should `couldn't read your organization's settings or policy` keep appearing, look at your network. If it blocks `api.anthropic.com`, ask your administrator to allow that host.

Code Mode is the experimental feature in which Claude writes JavaScript that makes several tool calls in one step. People who use a cloud provider without the Enterprise Admin Console sign-in can instead unset `ANTHROPIC_API_KEY` and run `claude auth logout`, which also removes saved MCP server logins and plugin secrets.